Coaches using a running club's iPhone app often switch to another app in the middle of a video check-in and then come back. Lena, who maintains the app, has to decide how much to save when that happens: nothing, everything, or something in between.

The Zoom plugin for Claude addresses this in the iOS Join/Start Pattern of its Meeting SDK skill, found in the anthropics/knowledge-work-plugins repository. One of the pattern's three guardrails reads: "Persist minimal state needed for background recovery."

Two points follow for Lena. The app should persist some state so that it can recover after going to the background, and what it persists should be limited to what that recovery needs. The guardrail accompanies both flows in the pattern, joining as an attendee and starting as a host.